**Q: Where could personal information in Claude's training data even come from?**

Anthropic identifies four sources of training data that may contain personal data:

1. Information that is publicly available on the Internet.
2. Datasets that Anthropic obtains from third-party businesses under commercial agreements.
3. Data supplied by Anthropic's users or by crowd workers.
4. Data that customers allow Anthropic to use to improve Claude, for example Claude Code sessions from the Development Partner Program.

The fourth source depends on permission: for commercial products such as Claude for Work and the Anthropic API, participating in the Development Partner Program is the customer's choice. Anthropic also says that it does not actively set out to train on personal data.